**Tracing a continued turn back to your message**

After an interruption, an application on the TypeScript Agent SDK may see frames from both the original attempt and its continuation; the `resume_reason` field tells them apart. Which message does the continuation answer? If the last prompt before the interruption was your regular, non-synthetic message, either the opener or a mid-turn pickup, the continuation begins by answering it and echoes its `uuid` in `user_message_uuid` (Agent SDK v0.3.268 onward). Otherwise it starts out answering none of your messages. Either way, Claude Code switches to a regular message it picks up between tool calls. Such continuations run under `CLAUDE_CODE_RESUME_INTERRUPTED_TURN`.